# Capability chart: three kinds of `org:admin` token

Every call to the Workload Identity Federation (WIF) endpoints of the Claude Admin API carries an OAuth bearer token with the `org:admin` scope. The scope goes only to admin-role users and service accounts, and it covers the whole organization. How the token was obtained decides its identity and its limits.

| Origin | Acts as | Limit to remember |
|---|---|---|
| `ant auth login --profile admin --admin` | A user | Short-lived |
| The same login with `--scope "org:admin"` instead of `--admin` | A user | Short-lived, and can't call Claude |
| A federation rule used by CI or automation | A service account | Cannot perform every WIF management operation |

The first row is the normal terminal path and needs the latest `ant` CLI. The second row is the fallback for a sign-in that fails with `This organization doesn't allow signing in without an API key`. After that error, rerun the sign-in commands with the substituted option, and expect a token that manages the organization without being able to call Claude. Neither terminal row is the route for organization webhooks, which have their own way of signing in.

In the third row, the client determines who trades the workload's identity token for an access token. The SDK and the `ant` CLI do it on the first request. Ahead of the access token's expiry, they read the identity token afresh and exchange it again. A workload built on curl gets no such help. It performs the same token exchange as any other federated workload, receives a short-lived `org:admin` bearer token for its JWT, and places that token in the `authorization: Bearer` header.